**Q: I installed a Claude Code mod on my work laptop and nothing happens. The debug log says something about mods being limited by policy. What is that?**

You're probably looking at this message from Claude Code's built-in guard:

```
mods are limited to your organization's by policy (allowManagedModsOnly)
```

It means your organization allows only its own mods, so the one you installed was refused. The name in parentheses, `allowManagedModsOnly`, is the option your administrator sets.

The message appears in the debug log, which you get by starting the session with `claude --debug`. It also appears in the transcript if the session hot-reloads a plugin directory, for example an interactive session started with `--plugin-dir`. Note that `claude plugin test` doesn't report this setting, so that check won't reveal the restriction.